Appending a returned summary to the old history, when it should have replaced that history, leaves the summarized messages ahead of the `compaction` block. Claude's on-demand compaction (beta header `compact-2026-09-04`) rejects this with a 400, `compaction_block_misplaced`; delete those messages so the block leads the list. The opposite slip is asking for a summary of nothing, for instance `"messages": []` or any list lacking `user` and `assistant` content. Send one or more such messages to clear that 400, whose code is `compaction_nothing_to_summarize`.